Reviewers at a travel booking site have reached a finding on some flagged messages, but nobody has integrated another API. Their tooling can already write objects to a Google Cloud Storage bucket, and they name files after internal ticket numbers.

Enterprise Frontier Safeguards (beta) accepts a response file, which is how you respond to a Safety Case (Anthropic's request to investigate messages) without the Safety Cases API. It tells Anthropic that your team investigated and what it found.

Ticket numbers won't work as names. Use the Safety Case's `id`, which starts with `rvc_`, and put the same ID in the file's `case_id` field. In Google Cloud Storage, the path begins with your Anthropic organization ID:

```
<organization ID>/review-responses/rvc_01Hq3Zt8KpWv5NcR2yLbXs7D.json
```

On Amazon S3, the path is `review-responses/<case_id>.json`.